The pull request review crew is a project in the `pr-review-crew/` folder of the anthropics/claude-quickstarts GitHub repository. It is a crew of Claude agents that reviews each pull request that's ready for review. Five roles divide the work. A bug hunting agent finds bugs, and a verifier proves each one with a failing test that the crew's own code runs. A skeptic then scores whether the bug is worth fixing, a patcher writes the fix, and a reviewer tries to break that fix.